# Network limits and web tools in Claude Managed Agents

A Claude Managed Agents cloud environment can use `limited` or `unrestricted` networking. Under `limited`, the environment has a list named `allowed_hosts`. On October 7, 2026, that list started to govern the `web_search` and `web_fetch` tools too.

**Effects at call time**

| Situation under `limited` networking | `web_fetch` | `web_search` |
|---|---|---|
| Host not matched by `allowed_hosts` | `url_not_allowed` error result to the agent | Results from that host omitted |
| `allowed_hosts` lists no hosts | No page returned | No search result returned |

Neither `unrestricted` networking nor a self-hosted environment places this limit on the two tools.

**Granting access.** A host becomes reachable for these tools when it is added to `allowed_hosts`. The `allow_package_managers` and `allow_mcp_servers` settings contribute no hosts for them. Each addition has a side effect, because the host also becomes open to the sandbox.

**Matching.** An entry stands for one exact host unless it begins with `*.`. A list of `["example.com"]` therefore does not include `docs.example.com`.

**Effects at session time.** A web tool can carry its own `allowed_domains` list. The October 7 change also introduced a consistency check under `limited` networking: if an enabled web tool's `allowed_domains` has an entry that is not within `allowed_hosts`, creating the session fails with a 400 error. A session update that adds such an entry fails the same way. Two fixes exist, which are adding the host to `allowed_hosts` or removing the entry from `allowed_domains`.